One compaction function, run on three Claude API conversations, can earn three different labels when replayed thinking fails its prefix check. The function summarizes older turns and keeps the tail each time, yet the diagnosis header's word varies with the amount removed: `compaction_summary` here, `tail_kept` there, and `unknown` with `kind=blocks_replaced` elsewhere. Matching on a single word would therefore miss some cases. Identification should rest on the attribution lines from `prefix_diff.py` combined with the kind, either `blocks_replaced` or `blocks_removed`.